The Zoom plugin's team-chat skill, part of the partner-built section of Anthropic's knowledge-work-plugins repository on GitHub, warns that admin policies may prevent channel creation through the Zoom Team Chat API. The warning appears among the pitfalls in the skill's channel-management example. It matches the condition the skill places on creating channels as a use case: creation applies only where the API and account policy support it.